**A session with nothing to do but wait**

Once a Claude Managed Agents session has run out of other work while a tool call is still unanswered, it tells you so with an event. This beta feature reports the outstanding calls by their IDs in `stop_reason.event_ids`, and custom tool calls lacking a custom tool result are listed there too. To recognize the signal, look for `session.status_idle` with `stop_reason.type` equal to `requires_action`. A session that uses async tools might not send it at all.